**Worked example: Segment code for a SaaS app with Product Tracking Skills**

Suppose a developer has a SaaS app with some analytics already in it and wants Segment integration code. She has installed Product Tracking Skills, a Claude marketplace plugin for product analytics instrumentation. The plugin's listing suggests several prompts to try, and four of them cover her job.

She opens with "model this product for tracking" and follows it with "audit our current analytics". The plugin's auditing skill is `/product-tracking-audit-current-tracking`, whose job is to inventory the instrumentation that already exists.

Her third prompt is "design a tracking plan for our app". The skill for this stage, `/product-tracking-design-tracking-plan`, produces an opinionated plan with explicit deltas.

With a plan in hand, she types "generate Segment implementation code from our tracking plan". Two skills deal with implementation. `/product-tracking-generate-implementation-guide` supplies SDK-specific patterns, and `/product-tracking-implement-tracking` writes typed wrapper functions, identity management and integration code ready for the codebase.

Segment is not the only possible target. The listing states that the plugin generates production-ready SDK wrapper code for 25+ analytics platforms, and it names Amplitude, Mixpanel and PostHog along with Segment.

When a new feature comes up afterward, she can use the fifth suggested prompt: "what tracking does this new feature need?"